**Q: My agent wrote half a file to disk. The streamed response had a `tool_use` block with parsed input, so how was it incomplete?**

A `tool_use` block can exist without being finished. Two Claude API stop reasons produce that: a `refusal` can cut the block off mid-input, and `max_tokens` can leave truncated arguments that the Python SDK's tolerant parser, under eager input streaming, still turns into a valid partial object. Read `stop_reason` before executing:

```python
tool_uses = [b for b in response.content if b.type == "tool_use"]
if response.stop_reason in ("end_turn", "refusal") or not tool_uses:
    break
if response.stop_reason == "max_tokens":
    raise RuntimeError("tool input truncated; retry with a higher max_tokens")
```

After a refusal there is nothing to run. If the token limit caused the truncation, retry the request with a higher `max_tokens`.